**Looking for a credential that slips past the rules**

A car-repair booking platform has sandbox code that updates a deployment. Knowing that this call fails with API keys from a `limited` cloud sandbox on Claude Managed Agents (beta, header `managed-agents-2026-04-01`), in stages from December 14, 2026, one engineer suggests an access token. Another offers a Claude credential from a parts supplier.

Neither idea works. Claude API access tokens fail in the same cases as API keys, and other Claude credentials from another organization fail on every call documented as restricted. The fix is to run the deployment update outside the sandbox.

When the team reviews its remaining calls, one caution applies: the documented list of failing calls does not include every call that the API rejects, so a call's absence from that list doesn't prove that it will succeed.